Twelve regional brands of a hotel group each run their own Claude Enterprise organization. A developer wants one scorecard showing how every brand's security settings stand today, and currently asks each admin for screenshots.

The Compliance API's Security posture results endpoint replaces the screenshots. Security posture is the claude.ai page that compares an organization's settings with Anthropic's recommended controls. The endpoint answers what a control's result is at the time of the request, and it is meant for reporting across the organizations under a parent organization.

Each call reads one organization, so the scorecard makes twelve calls, one per brand, with a key holding `read:compliance_org_data` or `read:org_audit`. The response contains no history. If the group later wants to know what changed over time and who changed it, that information comes from the Activity Feed.